**What comes back when one vaulted secret is fetched, and how it is changed**

Metadata is what a `GET` on `/v1/vaults/{vault_id}/credentials/{credential_id}` returns in Claude Managed Agents (beta). That path identifies one credential, a single secret held inside a vault. A developer who needs to modify the credential keeps the path and sends `POST` instead. The metadata read goes by the name GetCredential, while the modifying request is UpdateCredential.